The fto-triage skill, found in the ip-legal plugin of Anthropic's claude-for-legal repository, states two points of patent law in the disclaimer it places on its freedom-to-operate triage. Patent infringement is strict liability. Willful infringement, which the skill says can follow from knowing about a patent and proceeding anyway, triples damages under 35 U.S.C. § 284.